**Q: Can I change which workspaces send spans to an existing Claude telemetry destination? Ours has a very long workspace list, around 900.**

In general yes, but not at that size. The `workspaces` parameter of the Claude API's beta Update a Telemetry Destination endpoint (`POST /v1/organizations/telemetry_destinations/{destination_id}`) sets the new workspace scope, meaning which workspaces the OpenTelemetry destination covers. It takes the same form as on create and can't be `null`.

The API refuses an update that changes the scope's type or sends `workspace_ids` while the destination's list has more than 750 workspaces. With about 900 listed, both kinds of update are refused. When you update other fields, such as `display_name` or `state`, omit `workspaces` and the stored scope is kept.